**File format of Claude Message Batch results**

*I expected one big JSON array back from the Message Batches API. Is that what the results file is? And which API version shapes its contents?*

It isn't an array. The results come in `.jsonl` format, in which every line is its own valid JSON object describing the outcome of one request in the batch. Each line pairs the request's `custom_id` with a `result` object. With the message body shortened, a line looks like this:

```jsonl
{"custom_id":"my-first-request","result":{"type":"succeeded","message":{...}}}
```

Parse the file line by line. The `type` inside `result` tells you the outcome, and a `succeeded` line includes the message. As for versioning, the results follow the API version of the request that created the batch.